**Q: Am I right that Claude is told to leave MoneyGuide's numbers exactly as they come, with no tidying or rounding?**

Yes. Anthropic's Claude for Financial Advisors plugin includes a meeting prep skill, `/pre-meeting`, that instructs Claude to quote every MoneyGuide figure exactly as the planning platform returns it. The skill's reasoning is that MoneyGuide's output is prose and is already rounded. Claude is therefore told never to recompute a figure, re-derive it or round it again. Missing values get the same treatment: if MoneyGuide doesn't return a figure, Claude is not to fill the gap with a number of its own.